A graduate student named Teo runs a long literature-review agent that calls search tools for hours and risks overflowing the typical 200k token context limit. He has no idea what size of history should prompt a cleanup, and no measurements yet.

He can turn on automatic context compaction, which swaps the conversation history for a summary, and keep the default trigger. With `tool_runner` in the Anthropic Python SDK (0.74.1 or later), the setting is:

```python
compaction_control={
    "enabled": True,
}
```

The trigger point is the `context_token_threshold` key, and its default is 100k tokens. The Claude Cookbook of November 24, 2025 calls that value a good balance for general long-running tasks, which describes Teo's job. He can experiment with other values later. This SDK-based method is intended for older models or for summarizing with a cheaper model; for Opus 4.6, server-side compaction is the recommended route.